Enterprise Frontier Safeguards (EFS) Transcripts for a customer who holds their own bucket exclude the following parts of the platform company's requests on Claude Platform:

- The system prompt
- Tool definitions
- MCP server definitions
- Output schemas

The company tells the customer about these four omissions as part of explaining what to expect from the linked workspace.